The ip-legal takedown skill in anthropics/claude-for-legal adds a step for non-lawyers, identified from the `## Who's using this` section of the practice profile, the plugin's configuration file. Claude asks whether the DMCA takedown has been reviewed with an attorney. If it has not, Claude generates a short brief to bring to one, covering the work, ownership, accused use, licensing check, fair-use analysis, signer and service provider. The skill argues that a few thousand dollars of attorney time is materially cheaper than a §512(f) suit over misrepresentation.